# Worked example: finding the effective effort cap in Claude Code

Effort level sets how much reasoning a model spends. Claude Code v2.1.267 and later can bound it with `maxEffortLevel`, whose values are `"low"`, `"medium"`, `"high"`, `"xhigh"` and `"max"`. Leaving the key unset, or using `"max"`, means no bound.

Suppose managed settings contain:

```json
{
  "maxEffortLevel": "high"
}
```

A developer's user settings contain:

```json
{
  "maxEffortLevel": "medium",
  "modelSettings": {
    "claude-sonnet-4-6": {
      "maxEffortLevel": "max"
    }
  }
}
```

**Case 1: `/effort xhigh` on Sonnet 5.** The caps are `high` and `medium`. The lowest applies, so the request runs at `medium`.

**Case 2: `/effort xhigh` on Sonnet 4.6.** The `modelSettings` entry lifts the user file's cap for this model, since that file sets both keys. It has no effect on the managed cap, which comes from a different source. The request runs at `high`.

**Case 3: `/effort low` on either model.** Levels below the cap stay available, so the request runs at `low`.

Asking for the higher level another way changes nothing. The cap also covers the `/model` picker, the `--effort` flag, `CLAUDE_CODE_EFFORT_LEVEL`, the `effort` frontmatter of a skill or subagent, and a model's own default level. It holds on every provider, including Amazon Bedrock, Google Cloud's Agent Platform and Microsoft Foundry. One warning applies throughout: Claude Code enforces the cap on the client, and so some requests can run above it.